# Anatomy of a thinking-binding error message

Claude models with preserved thinking, such as `claude-opus-5-6` and `claude-sonnet-5-5`, run a prefix check: a thinking block is valid only while the content before it matches what was there when Claude produced it. A failure can come back from the Messages API as a 400 error:

```text
messages.1.content.0: Invalid `signature` in `thinking` block. The block is bound to a different conversation. Remove the block, or set `thinking.block_binding.prefix_mismatch_behavior` to "drop_block".
```

Each part deserves a different level of trust.

**The position.** `messages.1.content.0` points at the first failing block, and the edit that broke it lies somewhere earlier. The number isn't always your array index. A `role: "system"` message, or a second message in a row with the same role, is counted as part of the message before it, so the number can run low. The `path` of an entry in the response's `input_transformations` array counts every message on its own.

**The signature sentence.** This part is shared with other failures. A message that ends right after "Invalid `signature` in `thinking` block" is a different error, as are messages saying "cannot be modified" and those about `budget_tokens`, `temperature`, or a prefilled reply. Setting `prefix_mismatch_behavior` might not clear any of them.

**The identifying phrase.** "The block is bound to a different conversation" is the only text code should match in the `message` field. The type can't help, since every 400 is `invalid_request_error`, and this error carries no `error.details.error_code`.

**The diagnosis.** Where the API can tell, a further sentence names the difference: `system`, `tools`, the first differing message or block, missing or new content, or an earlier thinking block that is absent or out of order. That sentence is for people to read. Its wording can change, so it doesn't belong in a string match.